**Why a Claude apps gateway replica can be killed mid-drain**

An orchestrator kills a Claude apps gateway replica before its open requests finish draining when the time it allows is too short. The required margin is 5 seconds or more beyond the gateway's drain window, so a 110-second window calls for at least 115 seconds. A Kubernetes `preStop` hook uses up part of the allowance, because counting begins before the hook runs, so its duration is added on top. The allowance is the grace period, 30 seconds by default, configured as `stopTimeout` on Amazon ECS and `terminationGracePeriodSeconds` on Kubernetes.